QuickBooks has a built-in "I don't know" category called "Ask My Accountant", and a transaction filed there counts as uncategorized during month-end work. So does a transaction with a blank or null category, or one filed under "Uncategorized Income", "Uncategorized Expense" or "Uncategorized Asset". Claude is told to flag all five cases by reading the account category field `AccountRef.name`, under the rule set by the month-end-prep skill of Anthropic's small-business plugin.